**SKILL.md and credentials in claude-tag-plugins**

`SKILL.md` is the file in each anthropics/claude-tag-plugins plugin that holds the connection guide and core operations for a SaaS service. The repository's contributing guidelines say it should describe how Claude should authenticate to the service's API and how Claude should call it. They also set a firm rule for secrets: credentials must be referenced as environment variables and must never be hardcoded in the file.